**How do I stop Claude Code from loading one particular MCP server that my repo's `.mcp.json` defines?**

Add the server's name to `disabledMcpjsonServers`. This Claude Code setting rejects specific servers that a project's `.mcp.json` file defines. Its value is an array of strings, and each string has to match the server name as written in `.mcp.json`:

```json
{
  "disabledMcpjsonServers": ["filesystem"]
}
```

The key is valid in any settings file: user (`~/.claude/settings.json`), project (`.claude/settings.json`), local (`.claude/settings.local.json`) or managed settings that your organization deploys. Once a server appears in the list in any file that a session loads, that session skips it and doesn't prompt you. The key is unset by default.